**`loadCorpus` and the scale path of the fraud-detection skill**

`loadCorpus` is the in-memory route of the fraud-detection skill in Anthropic's anthropics/healthcare repository: small corpora are loaded and detectors iterate an array. For 250K+ claims, the skill's `scripts/CLAUDE.md` describes DuckDB joins instead. Claims stay in-table and each `dNN-*.js` detector issues:

```
CREATE TABLE findings_dNN AS SELECT … FROM claims JOIN <ref>
```

Adjudicate and synthesize agents then query per NPI on demand instead of receiving the full sweep. The reference tables are already in place for those joins.